A penetration tester examining a retailer's assistant tries to find a request field or tool argument where she could type someone else's user id and act as them.

In the reference agents of anthropics/commerce-agents, she finds none, because identity is held on the server. Session start binds the authenticated principal (the user, merchant or operator the session acts for) to an unguessable session id. Later requests carry only that id, and routes read the principal from the stored record; `SessionStore.start` and `session_dependency` in `examples/demo_common/sessions.py` do this. No request field or tool argument names a user, merchant or operator. For the MCP servers the arrangement depends on the setting: the reference MCP servers take the principal from their environment, while a production server takes it from its request.